**Empty blocks aren't safe to strip in a Claude Opus 5.6 agent loop**

A history filter that discards content with no visible text can break tool use on Claude Opus 5.6. If it removes part of the `thinking` blocks from an assistant turn before the tool results go back, the Messages API responds with a 400 error. Rewriting those blocks or rearranging them has the same outcome. The rule is to send thinking blocks back unchanged, echoing the whole assistant message with its empty blocks intact.